**Comparison: ad changes by platform in the Windsor.ai plugin for Claude**

The Windsor.ai plugin in the Claude marketplace can change advertising accounts, and its listing gives each platform a different set of actions.

| Platform | Create | Adjust |
|---|---|---|
| Google Ads | Search and Display campaigns, ad groups, responsive search ads | Pause or enable; budgets, bidding strategies, target CPA or ROAS, geo and language targeting, ad schedules, keywords, negative keywords, Customer Match lists |
| Meta Ads | Campaigns, ad sets, image or video ads; duplicates of ad sets | Pause or enable; budgets; edits to targeting, bids and creative; boosting posts |
| LinkedIn Ads | Ads built from existing posts | Pause or enable; budgets; targeting; schedules |
| TikTok Ads, Microsoft Ads, Amazon Ads, ChatGPT Ads | None listed | Pause or enable; budgets |

CPA stands for cost per acquisition, and ROAS stands for return on ad spend.

Google Ads and Meta Ads are the two platforms for which the listing describes creating whole campaigns. LinkedIn Ads sits in the middle, adding targeting, schedules and post-based ads to the basic controls. For TikTok Ads, Microsoft Ads, Amazon Ads and ChatGPT Ads, the listing names only pausing, enabling and setting budgets.

Two rules apply to these changes, according to the listing. Claude asks the user to confirm each change before it runs, and any new campaign, ad set or ad is created in a paused state.